A training coordinator plans to review attendance for the year's Zoom workshops in December, including who joined each one and when they left. Waiting that long is a problem for part of the data. The data retention notes in the usage reporting guide of the Zoom plugin for Claude give two different windows. Meeting and webinar reports are available for 12 months. Participant reports are available for only 1 month after the meeting ends.

By those figures, a March workshop's meeting report can still be fetched in December, but its participant report is past its window. The coordinator needs to pull participant data within a month of each workshop and store it. The guide's request for it needs an admin or owner account and the `report:read` scope:

```bash
curl -X GET "https://api.zoom.us/v2/report/meetings/{meetingId}/participants" \
  -H "Authorization: Bearer {accessToken}"
```